Fatima's data security team has Claude Enterprise going live next week and no time for a long deployment. She wants risky conversations and file uploads ranked so that her two analysts look at the worst ones first.

Cyera integrates with Claude Enterprise through the Claude Compliance API, giving security teams visibility into conversations, files and user activity. Every interaction is analyzed through OmniDLP and enriched with Cyera's 95%-precision data classification and risk scoring. This helps teams identify sensitive data exposure, detect risky or unsanctioned behavior and maintain audit-ready oversight from day one. Deployment takes minutes.

To get started, Fatima contacts her Cyera sales rep. On the Claude side, her organization's Primary Owner has to enable the Compliance API from Organization settings > API, and an access key is created on that same page.